Someone at a parcel-locker company widened the URL paths on which Claude's Slack assistant uses the courier-service login, and the team's alert for login edits stayed silent.

The alert listens only for `ccr_agent_proxy_credential_updated` in the Claude Tag Activity Feed. A change to a credential's `path_prefixes` alone doesn't record that event; it records only `ccr_agent_proxy_rule_updated`. The alert must subscribe to both, and the rule event names the credential's `id` in `injected_credential_id`.

The credential event covers three fields in `updated_fields`: `display_name` and `auth` under their own names, and `allowed_hosts` as `host_constraint`. Neither event holds the text of a path prefix, so the alert should read the credential to show the current paths; a read-only credential's paths appear only in claude.ai. The Claude Tag API is in beta and available only to Claude Enterprise organizations.